By default, the `ant` CLI's `ant apply` is conservative with Claude API resources in three ways. It refuses a plan when a resource was edited, archived or deleted outside your files. It leaves a resource in place after the file declaring it is gone. And it keeps a GitHub-URL skill on the commit saved in the lockfile. Going ahead despite outside changes, and overwriting them, takes `--force`. Removing the undeclared resource takes `--prune`. Resolving the skill's URL afresh takes `--upgrade`.